**Q: A client asks my MCP server for push delivery on an event type that only offers polling. That's an invalid params error, right?**

It is `Unsupported` (`-32026`). The MCP Events extension proposal (SEP-3415, created 2026-10-05) uses that code when a request is well-formed but asks for a capability or option that is not supported, such as a delivery mode the event type does not offer. The `data` field identifies it:

```json
{ "feature": "deliveryMode", "value": "push" }
```

`InvalidParams` (`-32602`), the standard JSON-RPC code, is for requests that are statically invalid. It applies when the arguments do not match the event's `inputSchema`, when the callback `delivery.url` is malformed or not `https`, or when `delivery.secret` is not a valid `whsec_` value.